Prompt caching has a minimum prompt length that differs by model: 1,024 tokens on Claude Opus 4.8 and 512 tokens on Claude Fable 5.2. Prompts of 512 tokens or more can create cache entries on `claude-fable-5-2`, including ones that fell below the older threshold. No code changes are required for this, but prompts near the minimum deserve a review during migration.